**Restricting a custom security pattern to part of a project**

A rule about multi-tenant queries may only matter under `src/tenants/`. In Claude Code's security-guidance plugin, globs are compared with the file's full path, so a project-relative pattern has to begin with `**/`:

```yaml
paths: ["**/src/tenants/**"]
```

The field that limits a per-edit rule to matching files is `paths`. To leave certain files out instead, list them in `exclude_paths`, which follows the same matching. Each field is an optional list inside a rule entry in `.claude/security-patterns.yaml`.